The less exhaustive scaling options for a Claude support chatbot are the ones to consider before adding further layers to the application architecture. There are two of them. One is getting the most out of existing prompts by optimizing them through prompt engineering. The other is adding tools to the prompt, which can include prompt chains, and checking whether the required functionality can be reached that way. Architecture can still evolve as complexity grows, but these come first.